Claude doesn't verify that work belongs to the claude.ai project or project tag it's reported under. In Usage and Cost Analytics API reports by project and project tag (beta, Claude Enterprise only), both labels are self-reported. People pick the project where they do their work, and people pick the tags on that project. Account for this before charging costs back from the reports.